**When Claude Code sandbox deny entries have no effect**

If sandboxed commands in Claude Code reach a path listed under `denyRead`, `denyWrite`, or `ask`, or read a location that is normally hidden by default, filesystem isolation may be off. In that state, deny entries under `credentials.files` also go unenforced, and so does any `mask` entry that fell back to denying. A `mask` entry that was applied continues to work, as do `credentials.envVars` entries. The cause is `sandbox.filesystem.disabled` set to `true`, though `CLAUDE_CODE_SUBPROCESS_ENV_SCRUB` set to `1` preserves some filesystem limits.